**`agent_with_overrides` in Ruby session code**

`agent_with_overrides` names a form of the `agent` parameter of `client.beta.sessions.create` in Claude Managed Agents. It replaces values that normally come from the agent object, namely `model`, `system_` (the system prompt) and `tools` in the Ruby SDK. Its reach is a single session: the override holds for the session that was created with it and for no other. The agent must still exist first, since every session needs one that `client.beta.agents.create()` has made.